**Q: I run IT for our engineering group. How much say do I have over Claude Code mods on developers' laptops?**

Managed settings are your control point. A mod is a plugin that runs unsandboxed code inside Claude Code with the installing user's permissions, and managed settings let you decide three things: whether mods run on users' machines at all, which mods run, and in what order. You can deploy those settings as a file, through MDM, or from the claude.ai admin console. If allowing or refusing mods isn't precise enough, your organization can also install a mod of its own that watches what other mods do or refuses their actions.